Hookify rules are active as soon as their files are created, with no restart. The reason is that the hookify plugin's hooks are already loaded and read the new rule files on the next tool use. The `/hookify` command ends its procedure by having Claude tell the user: "Rules are active immediately - no restart needed!"